Adjustments & Rationale is the table in part 3 of the Rebalance Rationale Memo template in Anthropic's Claude for Financial Advisors plugin. Its six columns are Account, Action, Security, Amount, What it addresses, and "Advisor's rationale (why this serves the client's interest)". The What it addresses entry is taken from the draft plan. For the last column, the template tells Claude to enter the rationale only as the advisor stated it in the conversation, and otherwise to write "— advisor to complete".